`tasks/get` and `tasks/update` divide the work of handling an asynchronous task in SEP-2663, the Model Context Protocol (MCP) Tasks Extension proposal created 2026-04-27. `tasks/get` only reads: it is pure and idempotent, so any layer can cache it or replay it safely. `tasks/update` is where writes happen, and the eventual-consistency window that comes with writing is confined to that method. SEP-2663 has Final status and is preserved as a historical record of the accepted design, so the current MCP specification holds the authoritative requirements.